**I've been writing API specs for years and care less about portals. What does Swagger's Claude marketplace listing offer for the APIs themselves?**

Six of the tools in Swagger's Claude marketplace listing are API tools: `search_apis_and_domains`, `get_api_definition`, `create_or_update_api`, `create_api_from_prompt`, `scan_api_standardization` and `standardize_api`. Judging by their names, the first two find and retrieve, the middle two create or change an API, and the last two deal with standardization, one scanning and one standardizing. That set lines up with the listing's description, which says Swagger can search your API library, generate APIs from natural language, validate specifications against organizational governance policies, and automatically standardize and fix non-compliant APIs.